**Claude, Student, Professor: Who Does What in a Legal-Clinic Intake**

The client-intake skill in Anthropic's claude-for-legal legal-clinic plugin divides an intake among three parties. The table compares what Claude is instructed to produce with what remains for people.

| Matter | Claude's part | The human part |
|---|---|---|
| Conflicts | Follows the clinic's CLAUDE.md process and at minimum flags opposing parties the clinic represents or has represented, related parties, and positional conflicts | The professor reviews the flag; the skill does not resolve it |
| Issues from another practice area | Records what the client said and marks it uncertain whether the clinic handles or refers it | The professor makes that call |
| Facts, dates and conclusions | Lists verification prompts | The student confirms them before analysis |
| Distribution of the summary | Attaches a draft label and privilege notice | The student decides on distribution with the supervisor |
| Taking the case | Structures what the client said | The student analyzes and the professor judges |

A positional conflict arises when a case seeks something that would harm a different clinic client. The verification prompts cover three tasks: checking specific facts against the client or documents, confirming deadline dates from the notice or court document instead of the client's recollection, and researching any legal conclusion, which counts only as a starting hypothesis.

The label reads "[AI-ASSISTED DRAFT — requires student analysis and attorney review]". Its companion notice warns that the summary inherits the privilege status of the underlying client communications and that sharing it outside the privilege circle, including beyond the clinic, can waive privilege. It belongs in the clinic's privileged file store, appropriately marked. The summary closes by stating plainly, "This summary does not decide whether the clinic takes this case."